**A terminal loop for summary plus reply**

*Writing a little CLI with the Anthropic Python SDK. What does the loop look like if I want Claude's thinking summary and its final text printed live?*

Loop over the stream object itself, keep the `content_block_delta` events (incremental updates to a content block), and branch on the delta's type:

```python
client = anthropic.Anthropic()

with client.messages.stream(
    model="claude-opus-5-6",
    max_tokens=20000,
    thinking={"type": "adaptive", "display": "summarized"},
    messages=[{"role": "user", "content": "Plan a database upgrade."}],
) as stream:
    for event in stream:
        if event.type == "content_block_delta":
            delta = event.delta
            match delta.type:
                case "thinking_delta":
                    print(delta.thinking, end="", flush=True)
                case "text_delta":
                    print(delta.text, end="", flush=True)
```

The field names differ: summary text is in `delta.thinking` and answer text is in `delta.text`. On Claude Opus 5.6, expect a pause first, because the summary follows the end of reasoning.